**Our `policyHelper` in managed settings stopped seeing an environment variable that developers define in their user settings. Where is it supposed to come from now?**

From managed `env` or from the shell that launches Claude Code. Version 2.1.323 changed a managed settings `policyHelper` so that it no longer takes environment variables from user settings files or from files passed with `--settings`. A variable defined in either of those places won't reach the helper. Move whatever the helper needs into the `env` of your managed settings, or set it in the launching shell before Claude Code starts.